**I expected the reply from Claude to be a plain string, but `content` is a list. What am I looking at?**

In a response from the beta Claude Messages API, `content` holds what the model generated as an array of content blocks. Every block has a `type`, and the type determines the block's shape. A simple text reply looks like this:

```json
[{"type": "text", "text": "Hi, I'm Claude."}]
```

Text is one kind among several. The array can also contain thinking blocks, redacted thinking blocks, `tool_use` blocks, `server_tool_use` blocks and `web_search_tool_result` blocks. Read each block's `type` before accessing its fields, because a `tool_use` block, for example, has `id`, `name` and `input` rather than `text`.